Claude Tag can answer from a Slack channel alone, without any connection to outside docs. A question about a prior decision works this way:

```text
@Claude what did this channel decide about the retention policy, and when?
```

Such answers come from two places: the history of that channel and Claude Tag's memory, which is how channel knowledge accumulates.